Some questions sent to a home-wiring study app are one-line definitions, and others are multi-step load calculations. The developer has sketched a toggle that would switch the model's reasoning off for the easy ones and on for the hard ones.

With Claude Opus 5.6 (`claude-opus-5-6`), the toggle has nothing to switch. Thinking on this model is adaptive and always on. Adaptive thinking means that the model decides how much to think, and the developer steers that depth with the effort parameter.

The app's current requests set no effort at all. On the Claude API, such requests to Claude Opus 5.6 run at the default, `medium`. To change how deeply the model thinks for one class of question, the developer sets effort on those requests instead of building an on/off switch.